`BetaManagedAgentsUrlMcpServerParams`, in the package `com.anthropic.models.beta.agents` of the Anthropic Java SDK, describes an MCP server by `name` and `url`. Passing it to `.addMcpServer(...)` on `AgentCreateParams.builder()` declares that server on a Claude Managed Agents agent, created through the beta namespace. This example declares a server named `github` and adds an MCP toolset that refers to it.

```java
var agent = client.beta().agents().create(AgentCreateParams.builder()
    .name("GitHub Assistant")
    .model(BetaManagedAgentsModel.of("claude-opus-5-6"))
    .addMcpServer(BetaManagedAgentsUrlMcpServerParams.builder()
        .name("github")
        .url("https://api.githubcopilot.com/mcp/")
        .build())
    .addTool(BetaManagedAgentsMcpToolsetParams.builder().mcpServerName("github").build())
    .build());
```